# How to Add Notion to Claude Tag

These steps give Claude Tag a Notion connector, the connection through which Claude reaches Notion content. The work starts in Notion and finishes in the Claude organization settings.

**In Notion**

1. Create an internal integration. Notion explains how at https://developers.notion.com/docs/create-a-notion-integration.
2. Share with that integration each page or database that Claude should read. Claude can reach nothing until it has been shared.
3. Keep the internal integration secret at hand for the connect form.

**In Claude**

4. Open **Organization settings > Claude Tag > Claude's connectors**.
5. Click **Add** and select **Notion**.
6. Complete the two fields in the connect form:

| Field | What it holds |
| :- | :- |
| Claude's integration secret | The internal integration secret from Notion |
| Allowed websites | `api.notion.com`, already preset |

7. Check whether the form offers to include the Notion plugin, which tells Claude how to call Notion's API. If it does, leave the box selected. If it does not, add the plugin on the **Skills and plugins** tab.
8. Pause before saving if Notion should be available only in some places. The first credential added for a service from the **Claude's connectors** tab is on in every workspace and channel as soon as it is saved, so work out where the connector should apply beforehand.
9. Click **Connect** to save the connector.